**Coming from stateless request/response APIs: which Claude Managed Agents object is the ongoing conversation, and what do I get back from it?**

That object is the Session, at `/v1/sessions`. Unlike a one-shot call, a session in Claude Managed Agents is a stateful interaction with an agent. Three things define it at the start: the ID of an agent that you created beforehand, an environment (the template that configures how containers are provisioned), and the initial instructions. What it produces is an event stream, so your client reads the agent's progress as a sequence of events. Note the word "beforehand": the session points at an existing agent object from `/v1/agents`, and that agent must be created before you start the session.